MindMeister's template skills are pre-built workflows that come with its offering in the Claude marketplace, presented as a quick way to get started with mind maps. MindMeister names brainstorming, OKR planning, strategic frameworks, lesson plans and team meetings as areas they cover, and indicates that there are others beyond those five.